**My code had `result = client.messages.parse(..., output_format=Order, stream=True)`. How do I get my `Order` object back on version 1.x of the `anthropic` Python SDK?**

Open the streaming helper with the same `output_format`, collect the final message, and check why it stopped before reading the parsed value:

```python
with client.messages.stream(..., output_format=Order) as stream:
    message = stream.get_final_message()
if message.stop_reason != "end_turn":
    raise RuntimeError(f"No structured output: {message.stop_reason}")
order = message.parsed_output
```

`parse()` has no `stream` argument in 1.x, while `client.messages.stream()` accepts the same structured-output types, so your `Order` class needs no change. Keep the `stop_reason` guard. `message.parsed_output` should be read only when the message ended with `end_turn`, and any other stop reason is raised as an error that names it.